For years, a network administrator at a regional manufacturer has focused on guarding the edge of the company's network and keeping intruders outside it. He now wonders whether that approach is still enough. Anthropic's guide "Zero Trust for AI agents" answers no. It argues that perimeter-based cybersecurity defenses, those built around the boundary of an organization's systems, can't keep up with modern threats. It adds that the threats themselves are accelerating. The guide attributes the acceleration to frontier AI models, which it says are shrinking the time between a vulnerability and a working exploit from months to hours. In Anthropic's view, the administrator's boundary is therefore falling behind attacks that are also getting faster, and the guide turns to Zero Trust for agentic deployments as its response.